"I flipped the switch on Friday, so why can my home laptop still call the API?" asks a developer on a library-catalog search tool. She wanted the team's Claude API keys to work only from known networks, turned on a toggle, and closed the tab.

She picked the right feature, IP allowlisting (in beta), which denies covered requests from public IP addresses that aren't on the organization's list. The toggle alone has no effect, because nothing changes until the page is saved.

For a Claude Platform organization, an admin or owner opens the Security page in the Claude Console (platform.claude.com/settings/security) and turns on **IP allowlist**. A Claude Enterprise organization has the same toggle in claude.ai, on the **Organization and access** page under **Organization settings**, where owners and primary owners can set it up. In both places, the ranges must be added and the change saved and confirmed.